**Errata for our internal wiki page on AWS and the SDK toolsets**

Three statements on the wiki misdescribed model support for the browser and computer use SDK toolsets. These are the beta Python and TypeScript SDK classes that let Claude work in a browser or on a desktop through the Messages API. The reference point below is the Claude API, which lists 14 models.

**Wrong:** "Amazon Bedrock mirrors the Claude API."
**Corrected:** Four Claude API models are absent from Bedrock's list: Claude Fable 5.2, Claude Mythos 5.2, Claude Opus 5.6 and Claude Sonnet 5.6. Bedrock has 10, namely Claude Fable 5.1 and 5, Claude Mythos 5.1 and 5, Claude Opus 5.5, 5 and 4.8, Claude Sonnet 5.5 and 5, and Claude Haiku 5.5.

**Wrong:** "Claude Platform on AWS is Bedrock's list under another name."
**Corrected:** Its list is built differently. Take the Claude API's 14, remove Claude Mythos 5.2, 5.1 and 5, and 11 are left: Claude Fable 5.2, 5.1 and 5, Claude Opus 5.6, 5.5, 5 and 4.8, Claude Sonnet 5.6, 5.5 and 5, and Claude Haiku 5.5. A project on AWS that needs Claude Opus 5.6, Claude Sonnet 5.6 or Claude Fable 5.2 with the toolsets therefore goes through Claude Platform on AWS, because Bedrock doesn't list those three.

**Wrong:** "Between the two AWS options, every model is covered."
**Corrected:** One model is on neither list. Claude Mythos 5.2 has the smallest platform footprint of the 14. It is listed on the Claude API, on both Claude Models on Google Cloud offerings (Anthropic managed and Google managed), and on Microsoft Foundry (hosted on Anthropic), and nowhere else. Together the two AWS lists cover 13 of the 14 models.